**Q: No `toolPolicy` entries, Auto mode on, still getting prompts from built-in connectors. Why?**

Auto mode normally lets a safety classifier decide on built-in write tool calls (Claude Desktop 19.39161.1 or later). When `toolPolicy` has no entry covering the tool, Claude Desktop on third-party (3P) deployments still asks the user in these cases:

- The call is to a GitHub tool in a Code session, including a scheduled task's run in the Code tab. Before 20.12914.0, Microsoft 365 write tools in a Code session prompt too.
- The user set the tool to **Always ask** (Claude Desktop 20.12914.0 or later).
- The tool is one of the eleven Microsoft 365 tools that ask in Auto mode.

Versions before 19.39161.0 ask before each call in Auto mode.